A teacher's aide is about to photocopy thirty copies of an algebra check that Claude prepared, and he pauses to see whether anything meant for the teacher needs cutting off first. Under the checklist of Anthropic's `k12-check-for-understanding` skill, there should be nothing to remove.

The skill has Claude produce two files, one for students and one teacher guide. The student file may hold only the prompts, the choices or response space, and the name/date line. Notes on what each response reveals and what to do next belong in the teacher guide. The same checklist line sets a rule for both documents: neither file carries a provenance marker or names a source, in keeping with the skill's ban on curriculum, publisher, or research attribution.